A bold primary accent and a warm secondary color are two of the roles filled in an autumnal palette from the theme-factory skill in Anthropic's GitHub repository anthropics/skills. The primary accent role goes to `#f4a900`, named Mustard Yellow, while the secondary role goes to `#c1666b`, named Terracotta. The theme that pairs the two colors this way is Golden Hour.